**Fields of a `plugin_errors` entry**

Each `plugin_errors` entry on `SDKSystemMessage`, the TypeScript Agent SDK's init message, describes a plugin load failure with up to four strings. `plugin` is the failing plugin's ID, or a positional tag such as `inline[0]`. `type` is the error category, `message` is display text describing the failure, and `path` is optional. Categories come from an open set that includes `path-not-found` and `manifest-validation-error`, so treat an unrecognized value as a generic failure. The array is declared in Agent SDK v0.3.283 or later.

```typescript
{ plugin: string; type: string; message: string; path?: string }
```